**What topics count as an MCP Interest Group?**

*Can you give me some real examples? I saw #hosting-wg mentioned and figured that must be a Working Group because of the name.*

The channel name is misleading there. SEP-1302, the Model Context Protocol governance proposal created on 2025-08-05, listed five examples of Interest Groups (discussion groups focused on problems) along with their Discord channels at the time:

- Security in MCP: #security
- Auth in MCP: #auth
- Using MCP in an internal enterprise setting: #enterprise-wg
- Tooling and practices for hosting MCP servers: #hosting-wg
- Tooling and practices for implementing MCP clients: #client-implementors

So two channels ending in "-wg" were offered as Interest Group examples. SEP-1302 is a Final historical record and reflects the channel names as they stood then.